The privilege-log-review skill in Anthropic's litigation-legal plugin (claude-for-legal repository) treats in-house counsel privilege as jurisdiction-specific and contested. For the US, it says in-house counsel communications are generally privileged when made to obtain or provide legal advice and the attorney is acting in a legal, not business, capacity; that distinction is fact-specific and contested. For the UK, it says the privilege is generally recognized, but the "dominant purpose" test applies and the line between legal and commercial advice is scrutinized.